**Q: Before I install the Netlify Skills plugin in Claude Code, I'd like to know its scope. Which parts of Netlify does it have references for?**

The marketplace listing for Netlify Skills names these areas for its skill references:

- serverless functions
- edge functions
- Blobs, which is object storage
- Netlify DB, which is managed Postgres
- Image CDN
- forms
- caching
- configuration
- CLI and deployment
- framework adapters
- AI Gateway

That range takes in code that runs on the platform, both object storage and a database, and the configuration and deployment of a site. The listing says the plugin bundles 12 skill references and describes them as covering the full Netlify ecosystem.